**Recipe: a weekly digest from meeting notes already on hand (Python, `claude-opus-5-6`)**

A team stores its meeting notes and wants three cited summaries each Friday. Nothing has to be searched at request time, so the notes go straight into the user message as top-level `search_result` blocks. This method fits three cases: results that were fetched beforehand, several results processed together as a batch, and tests of citation behavior on known content. The digest matches the first two. It applies to the Messages API; Managed Agents accepts search results in tool results only.

```python
from anthropic import Anthropic

client = Anthropic()

def digest(standup_text, review_text):
    notes = [
        {"type": "search_result",
         "source": "https://wiki.example.com/notes/standup-week-12",
         "title": "Standup Notes, Week 12",
         "content": [{"type": "text", "text": standup_text}],
         "citations": {"enabled": True}},
        {"type": "search_result",
         "source": "https://wiki.example.com/notes/design-review-week-12",
         "title": "Design Review Notes, Week 12",
         "content": [{"type": "text", "text": review_text}],
         "citations": {"enabled": True},
         "cache_control": {"type": "ephemeral"}},
    ]
    for ask in ["List decisions.", "List open risks.", "List owners and tasks."]:
        print(client.messages.create(
            model="claude-opus-5-6",
            max_tokens=1024,
            messages=[{"role": "user",
                       "content": notes + [{"type": "text", "text": ask}]}],
        ))
```

**The instruction.** Each request ends with an ordinary `text` block. A user message lets search results share its content array with any other block type, so an image or a document block could be added in the same manner.

**The titles.** Both follow one pattern and say accurately what the notes are. Citations carry the title, so readers of the digest see a descriptive label.

**The cache marker.** The design review is sent three times. Placing `cache_control` next to `citations` on that block caches it for reuse, which reduces cost and latency on the repeats, provided prompt caching's minimum cacheable length and other requirements are met.